Dele builds the back-office assistant that a furniture brand's staff use to manage their store. He plans to raise how many items one change may touch and assumes a plain number cannot affect caching. In Anthropic's `anthropics/commerce-agents` reference code it does: `max_items_per_change` and `max_search_results` set `maxItems` and `maximum` on tool schemas, so they are prompt bytes, values that render into the cached tool list or static system text. The other prompt-byte fields of `MerchantAgentConfig` (`merchant_agent/config.py`) are `enable_analysis`, `require_host_approval`, `approval_surface`, `stage_shows_preview`, and the system switches `enable_listing_edits`, `enable_inventory`, `enable_pricing` and `enable_campaigns`. The commerce-prompt-caching skill counts changing any of them as a redeploy with a miss on the next request, so Dele ships his new limit that way.